**Leaving a repeating job running, or ending it on purpose**

Jonas, a QA engineer, has a self-paced `/loop` in Claude Code rechecking a flaky test suite. He opens the conversation to look at progress, then wants to step out without ending the loop. In the past it sometimes went quiet after he left.

His loop lives in a background session, and opening its full conversation from agent view (research preview) is called attaching. Claude Code v2.1.295 separated two keys at the idle prompt of an attached session:

- `Ctrl+C` leaves the loop's pending wakeup alone, so pressing it twice detaches and the loop keeps running.
- `Esc` stops the self-paced loop and shows `Pending wakeup cancelled`.

Before that release, the first `Ctrl+C` could end a self-paced loop without saying so, and `Esc` didn't stop one that had moved to the background with the session. On v2.1.295 or later, Jonas presses `Ctrl+C` twice.